Users who build and manage PostHog dashboards from Claude have seven tools listed for that area. Five cover the create, get, get-all, update and delete names: `dashboard-create`, `dashboard-get`, `dashboards-get-all`, `dashboard-update` and `dashboard-delete`. The remaining two are `dashboard-reorder-tiles` and `add-insight-to-dashboard`. The Claude marketplace shows this set under the PostHog connector.